**Q: The clinical-trial-protocol skill drafts somewhere between 15 and 30 exclusion criteria, right? How are they grouped?**

That range is right. Step 2 of Anthropic's clinical-trial-protocol skill (anthropics/healthcare) tells Claude to write 15-30 numbered exclusion criteria in Section 5.2 of the protocol. They fall into ten categories, lettered A to J, each with its own count:

- A. Prior therapy: 3-5
- B. Active infections: 2-3
- C. Pregnancy/nursing: 1
- D. Intervention contraindications: 3-5
- E. Cardiovascular: 2-3
- F. Other comorbidities: 3-5
- G. Concurrent medications: 2-3
- H. Other malignancies: 1-2
- I. Lab/functional: 1-2
- J. Logistical: 1-2

Pregnancy/nursing is the only category fixed at a single criterion, which excludes participants who are pregnant or breastfeeding.